**I'm new to Linux networking. While setting up a Claude Code self-hosted runner for the Agent Proxy, should I leave Multipath TCP enabled?**

Turn it off. For a runner that runs directly on a Linux VM under the egress rule for the self-hosted Agent Proxy (public beta), disabling Multipath TCP is one of the kernel settings that go with the nftables rule. Run this on the runner's VM:

```bash
echo 'net.mptcp.enabled = 0' | sudo tee /etc/sysctl.d/99-claude-runner-egress.conf
```

It saves `net.mptcp.enabled = 0` in `/etc/sysctl.d/99-claude-runner-egress.conf`. Either include that setting in the VM image or reboot the VM before you start the runner. Afterward, the egress check script checks that it's in place.